**Looking for a switch that isn't there**

Two account executives, Owen and Sade, are preparing sales sheets on a rival vendor and want Claude to read the rival's website and customer reviews. Owen tells Sade to flip a setting first. Sade looks and cannot find it in her version of Claude.

The feature involved is Web Search, which lets Claude research competitor sites and reviews for a battlecard, a quick-reference sheet for selling against one competitor. Where Claude shows a web search toggle, as it does for Owen, it must be turned on for this research. Sade has the new Claude experience, which has no web search toggle: Claude searches the web when it helps. She has nothing to switch on, and she can go ahead and ask Claude to search for the competitor's website, G2 reviews and recent positioning.